Success on the current model is no guarantee that a request will be accepted after an upgrade. If the Messages API request still sends `temperature`, still ends `messages` with a prefilled assistant turn, or still declares an earlier computer use tool version, Claude Opus 5.6 can answer with a 400 error. For that reason, a migration to `claude-opus-5-6` involves reviewing the request settings as well as editing the model ID.